**The role and fields of a `tool_result` block**

`tool_result` is the Claude API content block that delivers a client tool's output. It travels in a message with the role `user`. Its `tool_use_id` repeats the `id` of the `tool_use` block in which Claude made the call, and `content` holds the output. For the call `toolu_01A09q90qw90lq917835lq9`, the message is:

```json
{
  "role": "user",
  "content": [
    {
      "type": "tool_result",
      "tool_use_id": "toolu_01A09q90qw90lq917835lq9",
      "content": "15 degrees"
    }
  ]
}
```